**I want Claude spend per team and per child organization. What has to be in place before `rbac_group_id` and `organization_id` work?**

Each has its own condition in the beta Usage and Cost Analytics API. The `rbac_group_id` dimension needs teams to be available to your organization. The `organization_id` dimension and its `organization_ids` filter (`organization_ids[]` in curl) need a parent organization's key. To report across child organizations, use a `read:analytics` key created at the parent organization level.

Plan for a failed request when a condition isn't met. A dimension that doesn't apply to an organization, such as `slack_channel_id` for Claude Console, normally comes back `null` on every row. These two return an error instead.